**I assumed the Claude usage analytics endpoint only returns the top few groups, like a leaderboard. Do I lose the long tail?**

You don't. The beta Claude API endpoint `GET /v1/organizations/analytics/usage` returns every combination across pages, with no capped top set. Each row is one combination of the dimensions you listed in `group_by[]` that had usage in the range. Setting `time_bucket_width` adds the time bucket to that combination, so you get a row per combination per bucket.

Rows are ranked by the metric in `order_by` or ordered by time bucket, so page one can look like a leaderboard, but the remainder follows on later pages. If you send neither `group_by[]` nor `time_bucket_width`, you receive a single row that aggregates the entire range.

```
GET /v1/organizations/analytics/usage?starting_at=2026-03-01T00:00:00Z&group_by[]=model&group_by[]=workspace_id
```